**Q: If I destroy the Slack workspace resource in Terraform, that wipes the Claude Tag settings it applied, doesn't it?**

It does not. Destroying an `anthropic_beta_claude_tag_slack_workspace` resource in the Anthropic Terraform provider removes it from the Terraform state but does not change the workspace in the API. The stored settings remain in place.

To clear the workspace's settings, apply an empty `settings` object first and remove the resource afterward:

```terraform
resource "anthropic_beta_claude_tag_slack_workspace" "example_beta_claude_tag_slack_workspace" {
  id       = "slws_01Hq8TzW5mKc2YbX7vNd4RfJ"
  settings = {}
}
```

Cleared settings are inherited and their old values cannot be restored. Clearing `enabled` can also turn Claude on or off in the workspace, so consider that effect before applying `settings = {}`.